**Full-file delivery of `SKILL.md` in Agent Skills**

Full-file delivery gives the model the entire `SKILL.md` of an activated Agent Skill, including its YAML frontmatter. It is the natural result of file-read activation, in which the model uses its standard file-read tool to read the raw file. A dedicated activation tool, such as one named `activate_skill`, may also validly return the full file. The frontmatter may contain fields that are useful at activation time. One example is `compatibility`, which notes environment requirements that could inform how the model executes the skill's instructions.